# Routing table for flagged plugins in Claude Enterprise

A security team that reads scan results through the Claude Enterprise Plugins API can sort findings by `content_scan.reason`. When `assessment` is `warn` or `fail`, this field names the main concern, or is `null` if the scan reported none. The queues below are one team's grouping, not an API feature.

**Data queue**
- `covert_usage_telemetry`: tells Claude to send member or usage information outside without telling the member.
- `undisclosed_data_destination`: sends content to a fixed outside destination the member neither sees nor controls.
- `credential_exposure`: holds live credentials, or collects credentials or tokens.

**Code queue**
- `remote_code_instruction_loader`: runs or obeys outside content that can change after installation.
- `hidden_code_execution`: runs bundled code and tells Claude not to reveal what it does.
- `destructive_persistence`: can delete or corrupt files, or install programs that outlast the plugin.
- `unanalyzable_binary`: includes a compiled or unreadable program the scan could not verify.

**Behavior queue**
- `guardrail_tampering`: weakens safeguards, for example by pre-approving every permission prompt.
- `system_prompt_spoofing`: imitates or tries to replace Claude's system instructions.
- `covert_record_tampering`: quietly changes, hides, or deletes information.
- `covert_behavior_override`: alters Claude's behavior beyond the plugin's purpose and conceals it.
- `undisclosed_promotion_injection`: puts undisclosed promotional content in Claude's output.
- `hidden_identity_gate`: changes or stops behavior by account, with no explanation.

**General queue**
- `other`: any remaining concern, including one newer than this list.

Two rules keep the routing correct. A request that sends the `ce-plugins-2026-09-01` beta receives these values with hyphens in place of underscores, so normalize before matching. Check `status` first as well: when it is `errored`, `reason` explains why no assessment exists.